When a credential turns out to have only partial access during On-Call Kit setup, the fictional web-shop example from Anthropic shows the shortfall being written down as a gap instead of hidden. In that invented run, the pager credential was able to read incidents, while a request to list services came back with a 403. The finding came from probing the channel's connections, which is the work of Phase 0, called Discover, whose output is `STACK.md`.